Anthropic's IP addresses page supplies the ranges for firewalls that filter a Claude Enterprise MCP tunnel stack's traffic by IP address. Take the ranges that the page lists as inbound, and allow outbound TCP 443 from your network to them. This rule covers the stack's connections to Anthropic. The word "inbound" is the page's label for the ranges; the tunnel stack needs no inbound firewall rule on your side.